**One directory, several business units**

A holding company runs Claude Enterprise with a parent organization and a child organization for each subsidiary. Farid, who administers the retail subsidiary, wants to give the "Analysts" group a different role and spend limit, but fears changing things for the analysts at the freight subsidiary.

That change stays local. Role assignments and spend limit assignments are configured independently in each child organization, and changes in one child don't affect the others. Group spend limits are relevant only to organizations with usage-based billing.

Groups work differently. Groups and SCIM sync, which pulls groups from the identity provider, are managed at the parent organization and shared across all child organizations. A change to who belongs to "Analysts," or a SCIM resync, propagates to every child under the same parent, so membership changes deserve coordination with the other subsidiaries.